Opening the prompt file of a game-localization agent, a new hire starts crossing out process rules by instinct. The agent runs on the Claude API, and hundreds of its past runs are already saved.

Those saved runs support an engagement census, a count that shows which scaffold instructions (the process rules wrapped around the task) are actually followed. It is done before any editing, in three steps:

1. For each instruction, name the artifact it demands, such as a plan-file write or a narration phrase.
2. Count that artifact in existing transcripts.
3. Subtract the prompt's own occurrences of the marker.

Step 3 is essential, because static prompt text otherwise masquerades as engagement. Near-zero corrected counts mark ignored text, which is nearly free while cached and saves nothing when deleted. The census directs the new hire's edits toward the rules that really trigger work.